**Decision Guide: Which Zoom Canvas Tools Match a Task?**

The Zoom Canvas listing on the Claude marketplace names the tools that come with connecting Zoom Canvas to Claude. The questions below sort many of them by what their names refer to.

**Does the task add or remove a block?** Two tools are named for blocks: `canvas_insert_block` and `canvas_delete_block`.

**Is the subject a data table as a whole?** The three table-level names are `canvas_data_table_create_data_table`, `canvas_data_table_list_data_tables` and `canvas_data_table_update_metadata`.

**Are the table's columns involved?** Four tools cover them:

- `canvas_data_table_create_column`
- `canvas_data_table_list_columns`
- `canvas_data_table_update_column`
- `canvas_data_table_delete_column`

**Are its rows involved?** Rows also have four tools:

- `canvas_data_table_create_rows`
- `canvas_data_table_query_rows`
- `canvas_data_table_update_rows`
- `canvas_data_table_delete_rows`

**Does the task concern a file's collaborators?** Adding them corresponds to `canvas_add_file_collaborators`, listing them corresponds to `canvas_list_file_collaborators`, and changing a role corresponds to `canvas_modify_file_collaborator_role`.

**Does it concern the file's general access setting?** The listing has a get tool and a modify tool for that setting, named `canvas_get_file_general_access_setting` and `canvas_modify_file_general_access_setting`.

A task that spans several of these questions, such as adding rows to a table and then adding a collaborator to the file, matches names from more than one group.